**Charts go missing when cleanup runs too early**

A sales-dashboard product has an agent write several chart files per request on a self-hosted Claude Managed Agents server. The backend downloads whatever is listed the moment the session turns idle, then deletes the session. Some customers receive three charts out of five.

Two behaviors of the self-hosted Files API (in preview) combine here. A session may become idle while the server is still storing its outputs, and deleting the session removes those outputs. The reliable sequence after the agent's turn ends has three steps:

1. Wait for the `session.files_synced` event, with a time limit.
2. List `session.error` events to see outputs that couldn't be stored.
3. List the session's files and download them.

Each request carries the betas `managed-agents-2026-04-01` and `self-hosted-files-2026-12-09`. The backend should delete the session only after it has every chart.